**Response times that look too slow in the browser**

Dmitri stress-tests his Model Context Protocol (MCP) server from a browser tab and finds latencies higher than he expected. He begins hunting for a bottleneck in his handler code.

Part of the delay may come from the measurement. A load test in the MCP Inspector web client runs in the browser and not on the backend, because the connection being inspected lives in the tab, along with its transport, OAuth tokens, headers and negotiated era. Every call therefore crosses the browser-to-backend hop. The page also records each call in the monitoring sidebar. The reported latencies include both.

Before changing any server code, Dmitri should close the monitoring sidebar and run the test again. With the sidebar closed, the figures measure the server instead of the page.